**Q: I need Claude's answer as JSON in a fixed shape so my code can read it. What do I send?**

Use structured outputs. In a Claude Messages API request, set `output_config.format` to an object whose `type` is `"json_schema"` and whose `schema` field contains the JSON schema describing the output you want. The `format` field is optional, so include it only on requests that need a defined shape. For example, to get a city and its country:

```json
{
  "output_config": {
    "format": {
      "type": "json_schema",
      "schema": {
        "type": "object",
        "properties": {
          "city": {"type": "string"},
          "country": {"type": "string"}
        },
        "required": ["city", "country"]
      }
    }
  }
}
```

Note that `format` sits inside `output_config`, not at the top level of the request body.